# Scenario Walkthrough: Three Requests From a Product Manager

A long-running Claude API assistant uses a model that runs the preserved-thinking check, under which each thinking block stays valid only for the conversation that produced it. It also uses prompt caching. Three product requests arrive in one week.

**"Let the harness rewrite old messages to tidy them."** An edit to earlier messages, `system` or `tools` restarts the cache and, on this model, invalidates prior reasoning as well. The engineer declines: `system` and `tools` stay constant for a session, and `messages` only grows.

**"Ship the shorter system prompt to everyone today."** Deployment is an edit from the viewpoint of a conversation already running, even if text only moves out of `system` or `tools`. The engineer serves stored bytes to existing conversations and the new bytes to new ones. Without that split, each running conversation would take one cold miss and, where the check is enforced, be rejected until its thinking blocks were dropped.

The manager asks whether dropping avoids the problem. Rejection is the default under enforcement; dropping is an opt-in request field, and a beta header is needed both for it and for the response's list of dropped blocks. Those blocks cost nothing, but rebuilding them through fresh thinking can leave the session more expensive.

**"Think harder on the difficult questions only."** A per-message effort change can do this with the cache intact, provided the model and the request's `thinking` setting both accept it. Otherwise the API answers with a 400, so the engineer verifies the combination before building on it.